A job runner at a subtitle-editing startup logs the full API response each time it starts an agent on a repository. One developer has begun writing a filter to strip the GitHub secret out of those responses, and another hopes to read the secret back later instead of storing it.

Neither plan fits Claude Managed Agents. On a `github_repository` session resource, the `authorization_token` field is never echoed in API responses. The response has no token to strip, and the token cannot be recovered from it, so the application keeps its own copy, for example in an environment variable.

The field is required, and its value must be a GitHub Personal Access Token with repository access. A Python `resources` entry looks like this:

```python
{
    "type": "github_repository",
    "url": "https://github.com/owner/repo",
    "authorization_token": os.environ["GITHUB_TOKEN"],
}
```